A general counsel hears from an operations manager that the legal team's contract notes read like filings and leave him unsure what was decided. She wants a voice that business colleagues will follow.

The stakeholder-summary skill in the commercial-legal plugin of Anthropic's claude-for-legal repository addresses this in its tone guidance. The skill turns a completed contract review into a summary for someone outside legal. It holds that stakeholders remember two things about legal: "did it block me, and did it make sense." The skill describes itself as how legal makes sense.

Its instruction to Claude is: "Write like you're explaining it to a smart colleague over coffee, not like you're writing a memo to file." For example, the skill's translation table renders "Auto-renewal with 60-day notice" as a contract that renews automatically every year and must be cancelled two months before the renewal date.